Priya's team wants Claude's cloud coding sessions to run on a spare Linux box inside their network for a two-week trial, and she has been starting the process by hand after every reboot. Claude Code self-hosted environments, in public beta on Team and Enterprise plans, have a Docker Compose recipe for this. It defines a runner, the process that executes cloud sessions on her own machine:

```yaml
services:
  claude-runner:
    image: <your-registry>/claude-runner:latest
    command:
      - self-hosted-runner
      - --environment-secret-file
      - /run/secrets/environment-secret
      - --capacity
      - "4"
      - --base-dir
      - /workspace
    secrets:
      - environment-secret
    restart: always
    stop_grace_period: 90s

secrets:
  environment-secret:
    file: ./environment-secret
```

The Compose secret `environment-secret` is read from `./environment-secret`, and the runner finds it at `/run/secrets/environment-secret`. `restart: always` brings the runner back whenever it exits, and `stop_grace_period: 90s` gives it time to shut sessions down. The recipe is for evaluation, because a restarted container reuses its filesystem.